**Troubleshooting: external key validation in the Claude API**

These entries cover the Validate External Key endpoint, part of the beta organization API, which tests an external key config against the customer's KMS.

*The call seems to hang for many seconds.* Anthropic performs an encrypt/decrypt roundtrip against the configured KMS key and waits up to 30 seconds for the answer. A long wait within that window is part of the process. If the roundtrip does not finish in time, the result is a `failure` status.

*The response is HTTP 200 but the key is not working.* An HTTP 200 does not show that the KMS roundtrip passed. A body such as `{"error": "error", "status": "failure", "type": "external_key_validation"}` arrives with HTTP 200 and still reports a failed validation. Check `status` first. When it is `failure`, the `error` field carries the error message as a string; when validation succeeds, `error` is null.

*The response is HTTP 403.* Look at `error.details.error_code` in the response body. This endpoint can return the code `sandbox_egress_restricted` with status 403. That is an API error response, which has a different shape from the validation result, where `error` is a plain string or null.

*Some other HTTP error appears.* Like any Claude API method, this endpoint can also return the general HTTP errors, so handle those alongside `sandbox_egress_restricted`.